**What comes back when I archive a tunnel with the Admin API? I need to write a parser.**

The Archive Tunnel endpoint (`POST /v1/organizations/tunnels/{tunnel_id}/archive`, beta and deprecated in favor of `/v1/tunnels` on the Claude API) returns a `BetaOrganizationTunnel` object describing the MCP tunnel. It has seven fields: `type`, which is always `"tunnel"`, plus `id`, `archived_at`, `created_at`, `display_name`, `domain` and `workspace_id`. Let your parser accept `null` for `archived_at`, `display_name` and `workspace_id`. A 200 response looks like this:

```json
{
  "id": "tnl_01Hx9Kp2RtQvMn3sWbYdLcF8",
  "archived_at": "2024-11-01T23:59:27.427722Z",
  "created_at": "2024-10-30T23:58:27.427722Z",
  "display_name": "Production",
  "domain": "a1b2c3d4.tunnel.anthropic.com",
  "type": "tunnel",
  "workspace_id": "wrkspc_01AbCdEfGhJkLmNpQrStUvWx"
}
```